Hook-specific output types arrived in version 0.2.166 of the Claude Agent SDK for Python. The release added typed output classes for hooks and also filled in hook input fields that had been missing. As a result, the code that implements a hook gained precise type information for its inputs and outputs in place of untyped dicts.